**Worked example: judging two prompt edits in a Claude cost search**

A team is running an eval-driven search to lower the cost of a Claude agent that uses tools. Before round 1 it registered the three adoption gates: quality band, cost margin and mechanism. A change is adopted only when it passes every one. Two prompt edits, tested in separate rounds, each carried the same prediction: "this edit removes duplicate lookups." The mechanism gate asks whether the predicted cause appears in the measurements, which here means fewer tool calls.

| | Held-out score in band | Cheaper beyond margin | Fewer tool calls |
|---|---|---|---|
| Edit A | yes | no, cost tied | yes |
| Edit B | yes | yes | no |

**Edit A** shows the right mechanism with a cost tie. The cost-margin gate demands that the candidate be strictly cheaper than the incumbent beyond the registered margin, at the stated pricing basis, and a tie falls short. The edit didn't bite, so it is rejected.

**Edit B** is the more tempting one, since the bill went down. Tool calls did not fall, though, so the saving came from something other than the predicted cause. That makes it an unexplained confound that will not survive contact with production, and it is rejected as well.

Both edits kept the held-out score inside the named band around the incumbent's score, which the team had stated before running. Passing that gate was necessary but could not carry either edit, so the incumbent prompt stays.